A response from the Claude API holds its output as blocks in `response.content`, so Python moderation code must locate the text before it can read the JSON verdict. Anthropic's batch moderation example scans for the first block whose `type` equals `"text"` using `next` and a generator expression:

```python
text_block = next(block for block in response.content if block.type == "text")
```

That block's `text` attribute contains the JSON that the prompt asked Claude to produce. Parsing it takes one further call:

```python
assessment = json.loads(text_block.text)
```